**Lookup drill: from app name to key in Claude Desktop on 3P**

Settings in Claude Desktop on 3P (third-party) have a display name in the app and a different, exact identifier used as the managed-configuration key. This drill goes from name to identifier for the credential helper script and for one renamed key.

| Name in the app | Key |
| - | - |
| Helper script | `inferenceCredentialHelper` |
| Helper script (Windows) | `inferenceCredentialHelperWindows` |
| Helper script arguments | `inferenceCredentialHelperArgs` |
| Helper script TTL | `inferenceCredentialHelperTtlSec` |
| Credential helper timeout | `inferenceCredentialHelperTimeoutSec` |
| Re-run helper for silent refresh | `inferenceCredentialHelperSilentRefreshEnabled` |
| Enable IPv6 in the workspace VM | `workspaceVmIpv6Enabled` |

The first three rows configure the script itself: the general key, the Windows key and the arguments. The next three cover timing and refresh: the TTL (time to live), the timeout and silent refresh. Every helper key starts with `inferenceCredentialHelper`, although the display names vary between "Helper script", "Credential helper" and plain "helper".

Exercise 1: a ticket asks to change "Credential helper timeout". The key is `inferenceCredentialHelperTimeoutSec`, not the TTL key.

Exercise 2: a ticket mentions `coworkVmIpv6Enabled`. That identifier is what `workspaceVmIpv6Enabled` was called before version 19.28495.0, so the ticket concerns IPv6 in the workspace VM.

Exercise 3: a ticket asks for the Windows helper script setting. The key is `inferenceCredentialHelperWindows`.

Each key in the table is in the Connection category and also works with the Admin Console.